**Tutorial: record cost per task in a Python evaluation harness for Claude Opus 5.5**

A suite that compares Claude configurations needs two numbers for every task: a score and a cost. Begin by pulling a few tasks from production logs, weighted the way real traffic is. Give each an outcome check, such as tests passing, a ticket closed, or a correct row count.

A task often spans several requests, so price each request and add the results. Every response's `usage` carries five counts with separate rates: uncached input, 5-minute cache writes, 1-hour cache writes, cache reads, and output. This helper takes `usage` objects from the Anthropic Python SDK and applies Claude Opus 5.5 (`claude-opus-5-5`) list prices:

```python
INPUT_PER_MTOK = 4.00
CACHE_READ_PER_MTOK = 0.20
OUTPUT_PER_MTOK = 20.00

def request_cost(usage):
    cache_writes = usage.cache_creation
    writes_1h = cache_writes.ephemeral_1h_input_tokens if cache_writes else 0
    writes_5m = cache_writes.ephemeral_5m_input_tokens if cache_writes else 0
    return (
        usage.input_tokens * INPUT_PER_MTOK
        + writes_1h * INPUT_PER_MTOK * 2.0
        + writes_5m * INPUT_PER_MTOK * 1.25
        + (usage.cache_read_input_tokens or 0) * CACHE_READ_PER_MTOK
        + usage.output_tokens * OUTPUT_PER_MTOK
    ) / 1_000_000

def task_cost(responses):
    return sum(request_cost(response.usage) for response in responses)
```

Writing to the prompt cache is dearer than sending ordinary input: a 5-minute write bills at 1.25x the input price and a 1-hour write at 2x. Reading from the cache on Claude Opus 5.5 costs 0.05x the input price, which gives the $0.20 constant. That multiplier differs by model, so change all three prices when you test another model. The division by `1_000_000` is there because the prices are quoted per million tokens.

Store the result of `task_cost` beside the task's score. For the aggregate, use the Usage and Cost Analytics API.